**The nested `traces` options in `OpenTelemetryOptions` (Anthropic Java SDK)**

`traces` is a nested group of options inside `OpenTelemetryOptions`, and it holds the content mode for tracing in the Anthropic Java SDK. `envOptions.traces()` returns the group, `toBuilder()` makes it editable, and `.traces(...)` on the outer builder puts the edited version back.

```java
var envOptions = OpenTelemetryOptions.fromEnv();
var options = envOptions.toBuilder()
    .traces(envOptions.traces().toBuilder()
        .contentMode(OpenTelemetryContentMode.CONTENT)
        .build())
    .build();
```

The finished options are passed to `.openTelemetry(...)` on `AnthropicOkHttpClient.builder()`.